**Giving Claude Science your Windows GPU and software**

Suppose an analysis needs the GPU or programs already installed on your Windows PC. Claude Science can reach them by running outside its default virtual machine, but your files are then less protected. Harmful code could get to them, and files in added folders can be deleted for good. The choice is also PC-wide, affecting all Claude Science chats there. To accept that trade, open a chat using the PC, choose **Compute**, pick the PC, and enable **Run directly on this PC**. Requirements include desktop app 19.28495 or later (Arm version 19.39161 on Arm), Windows 11 24H2 or later with the November 2026 update, and Owner approval on Team and Enterprise.